The developer of a karaoke playlist builder likes settings that flip both ways. He has scripted most of his configuration as on/off toggles, and he wants to treat "use our own encryption key" and "keep data" on Claude Platform as two more of them.

Retention stops being a toggle once a key is in place. After a customer-managed encryption key (CMEK) is attached to a Claude Platform workspace, data retention for that workspace can't be turned off. Getting back to a workspace that doesn't retain data takes two steps: create a new workspace, then move the traffic to it. The developer should plan the attachment as a one-way change for that workspace, and treat any later return to no retention as a migration of the playlist builder's requests to a different workspace.